**Wingify for Claude: campaigns and their reports**

Wingify is a plugin listed in the Claude marketplace. According to its listing, it helps teams do three things directly from Claude: analyze experimentation performance, review behavior insights, and manage testing campaigns. The listing presents it as a way to optimize digital experiences from Claude and to "supercharge your CRO workflow." The plugin is delivered as a set of named tools, and nine of them concern testing campaigns, their reports, and the account.

Four tools belong to setting up a testing campaign. Two are named for creating a campaign: `create_ab_campaign` for an A/B campaign and `create_split_url_campaign` for a split URL campaign. A third, `clone_wingify_campaign_tool`, is the one for copying a campaign. The fourth, `calculate_sample_size_tool`, is named for calculating a sample size.

Five further tools handle reporting and lookup. Their names begin with either "fetch" or "get":

- `fetch_campaign_report_tool`
- `fetch_campaign_daywise_data_report_tool`
- `get_campaigns_overview_tool`
- `get_campaign_variation_code_tool`
- `get_account_details_tool`

The two "fetch" tools both have "report" in their names, and the second adds "daywise_data". Of the three "get" tools, one names an overview of campaigns in the plural, one names the variation code of a campaign, and one names the details of the account. Four of the five mention campaigns, which leaves `get_account_details_tool` as the only one that does not.